With the investigation finished, an analyst at an events-ticketing company tries to upload the team's answer to Anthropic's request. The upload fails, although the same role opens every case file and message copy in the bucket.

Her role has only read permissions. In Enterprise Frontier Safeguards (beta) on Claude Platform, a team answers a Safety Case, a request to investigate a set of messages, by writing a response file to the `review-responses/` prefix of its Case bucket. On Amazon S3, a reviewer who writes responses needs two more grants:

* `s3:PutObject` on `review-responses/*`
* `kms:GenerateDataKey` on the bucket's key

These come on top of the read set: `s3:GetObject` on the prefix, `s3:ListBucket` on the bucket limited with an `s3:prefix` condition, and `kms:Decrypt` on the key. The administrator adds both grants to the reviewer role.